Moving brand copy into a new market or language involves keeping four things intact: cultural suitability, terminology, factual meaning and the brand's voice. For uses that include localization and translation review, the Claude marketplace plugin Brand Tone Skills - Automations.app lists a skill that adapts the copy supplied to it while preserving all four. The skill is named brand-voice-localization.